**Code review: a helper script for no-gap MCP tunnel changes**

The pull request automates the no-gap change for our Claude Enterprise MCP tunnel on one Docker Compose host, where a second Compose project (named in `NEW`) starts before the first is stopped. I'm requesting four changes.

**1. Split the start in two.** The draft brings up the whole new project at once. The proxy has to start alone, and the script must halt unless the log has `mcp-proxy listening`:

```bash
docker compose -p "$NEW" up -d mcp-proxy && sleep 5 && docker compose -p "$NEW" logs mcp-proxy
```

**2. Check both halves of the tunnel client condition.** The second start is:

```bash
docker compose -p "${NEW:?}" up -d && sleep 5 && docker compose -p "$NEW" logs tunnel-client
```

The draft looks only for `relay authenticated`. It also needs to stop if an `at capacity` line appears. Please add a comment that members' calls can land on either project once this client connects.

**3. Pause for the test.** The draft moves straight on to stopping the first project. It should wait while someone makes tool calls from Claude, repeating them until `docker compose -p "${NEW:?}" logs mcp-proxy` shows `request completed` with status `200` or `202`. If any call fails, the first project keeps running.

**4. Add the failure path.** All three checks above share one cleanup, which removes the new project and has to run before any retry:

```bash
docker compose -p "${NEW:?}" down
```

At that point, have the script tell the operator to undo or correct the edit immediately.